**Q: Just checking: when someone asks for a live transcript in a Zoom meeting, it's the host's side that gets notified in the Windows Meeting SDK, right?**

Right. The host receives `onRequestForLiveTranscriptReceived` when someone requests transcription. That is how the callback is described in the Windows captions guide of the Zoom plugin, a partner-built Claude plugin in Anthropic's knowledge-work-plugins repository. It belongs to `IClosedCaptionControllerEvent`, the SDK's caption event interface, and takes an `unsigned int` named `requester_id` and a boolean named `bAnonymous`. A related callback, `onRequestLiveTranscriptionStatusChange`, is called when the request status changes and receives the boolean `bEnabled`.

```cpp
virtual void onRequestForLiveTranscriptReceived(
    unsigned int requester_id,
    bool bAnonymous
) override;

virtual void onRequestLiveTranscriptionStatusChange(bool bEnabled) override;
```